**Which scope starts a knowledge management sync in Zoom Virtual Agent?**

Requesting a knowledge management sync in Zoom Virtual Agent takes an update scope, not a write scope: `zva:update:km_kb:admin`. Reading a sync takes `zva:read:km_kb:admin`. Unlike the article scopes, such as `zva:read:km_article`, these two are listed only in their `:admin` form. They belong to the endpoints Create sync request and Get sync respectively, according to `granular-scopes.md` in the Zoom plugin's oauth skill in the anthropics/knowledge-work-plugins repository.